The **Microsoft 365** remote template in Claude Desktop on 3P configures the Anthropic-hosted remote connector from three fields:

| Field | Value |
| - | - |
| Client ID | Application (client) ID of the desktop client app registered in Entra |
| Tenant ID | The organization's Directory (tenant) ID |
| Scope | `api://07c030f6-5743-41b7-ba00-0a6e85f37c17/access_as_user offline_access` |

The ID inside the scope string is that of Anthropic's connector app. FedRAMP and GovCloud deployments have a different connector app ID for that string and obtain it from their Anthropic representative.